**Telemetry headers** in Claude for Government, the setting for headers sent with every telemetry request to an agency's collector, saves as a full replacement. Whatever an administrator enters takes the place of all the headers saved earlier. Adding a new header or changing an existing one therefore means typing every header again, including those that are staying the same.